**Packing up on Friday, resuming on Monday**

All week, a developer has tuned an agent that drafts grant applications for a theater company, and its sessions hold useful draft files. The desktop should be idle over the weekend, so the developer starts copying files out by hand in case stopping destroys them.

Stopping the development Docker Compose stack of self-hosted Claude Managed Agents doesn't require that. In the terminal kept for `docker compose`, run:

```bash
docker compose down --remove-orphans
```

The command deletes the stack's containers. It keeps the database and the volumes that hold the sessions' files.

Be careful not to append `-v`. The variant `docker compose down --remove-orphans -v` deletes the database, and it is the first step of permanently erasing agents, sessions and their files.